A QA engineer named Sione told one Claude Code terminal to pass a bug report to another, and nothing showed up. He can't tell whether his setup lacks the ability or something blocked this one note.

Typing `/list-agents`, also available as `/peers`, separates the two cases for cross-session messaging:

- **The command isn't recognized**: the session doesn't have the feature. Work through the requirements, starting with `claude --version`. The minimum is v2.1.224 on macOS, Linux and WSL 2, and v2.1.234 on native Windows.
- **The command works but a send didn't arrive**: messaging is on and something narrower applies. A permission deny rule may remove the `SendMessage` and `ListAgents` tools, or the receiving session's inbound controls may hold or drop the message.

The command works for Sione, so he checks those narrower causes next.